Every Monday, Tomás loses his morning to the same routine at the bicycle retailer where he handles campaigns. He clicks through dashboards, exports reports and reads online mentions of the company one at a time, all to answer a few questions from his director.

The Brand24 app in Claude replaces those steps with a conversation. A user asks Claude questions about their brand, competitors or campaigns, and the answers are based on that user's Brand24 data. Its listing in the Claude marketplace presents this as an alternative to digging through dashboards, exporting reports or manually analyzing mentions. Tomás could type a request such as "Summarize my project from the last 30 days." or "Compare my brand with competitors." and receive a response drawn from the Brand24 projects he already has.